**Q: My plan doesn't come with the GitHub review service. Am I out of luck if I want Claude to look over my branch?**

No, there is a local route. Code Review is the managed service that a Claude organization turns on so that Claude reviews pull requests in its GitHub repositories. When your plan doesn't include it, Claude can still review your branch from a Claude Code session. The command for that local review is:

```text
/code-review
```

Keep the two apart: `/code-review` is a command you run inside Claude Code to review locally, while `@claude review` is a comment posted on a GitHub pull request to request a review from the managed Code Review service.